**Locating Claude's Slack settings in the Anthropic Python client**

A Python developer who needs Claude's settings for a Slack workspace or channel should look under the client's `beta` namespace. Workspaces are at `client.beta.organization.claude_tag.slack_workspaces`, and channels are at `client.beta.organization.claude_tag.slack_channels`. The `beta` segment matches the status of the interface behind them, which is identified by the header `experimental-claude-tag-2026-10-21`. Access is limited to organizations on Claude Enterprise. That interface is the Claude Tag API.